**Two Perspectives on Claude at YMCA South Australia**

The Claude case study on YMCA South Australia quotes two managers of the nonprofit, who emphasize different things.

Devan Seamans, Head of Marketing and Technology, speaks mainly about capacity. Seamans said the organization had needed "a way to multiply output," with the goal of cutting time on repeatable, structured work so that the team could concentrate on strategy and relationships. Looking at the outcome, Seamans treated time as an incomplete measure, saying "Hours saved doesn't really capture it," and pointed to long-wanted projects finally being delivered. In Seamans's experience, a week's project is now feasible in a day, "and often at a higher quality because Claude holds the organisational context I've built up over months."

Regan Marshall, IT Manager, speaks mainly about how people work. "The technical implementation was straightforward," Marshall noted. "The bigger investment has been in change management." The reason given was that AI calls for a fundamentally different way of thinking about work, a shift that takes time.

Marshall's illustration is a custom Claude skill built for Children's Services. The skill takes a site's draft risk assessment, checks it against the legislation, and judges whether the controls are specific enough to that site. Its output is a set of coaching questions about the gaps rather than a risk assessment, so the site director still does all the work. Marshall said this reframing, from writing a risk assessment to writing feedback on one, "shifted my perspective on making AI work more human-focused rather than result-focused."